**390+ tools for campaigns, deals and reporting**

A figure of 390+ tools is given by one Claude marketplace listing for a connector whose coverage spans campaigns, automations, contacts, deals, and reporting. Users can apply those tools, the listing says, to audit automations, review their pipeline, check audience health, or run campaign reports, with the results based on data in their own account. The connector making this claim is ActiveCampaign.